# Decision guide: which usage-limit notification should a Claude Code hook match?

When a claude.ai usage limit pauses a task, Claude Code can wait and then continue it. A `Notification` hook, a shell command that Claude Code runs when it raises a notification, can report how the wait ended. Three `matcher` values describe the outcomes, and all three require Claude Code v2.1.234 or later.

**You want to hear that work is moving again.** Choose `quota_auto_resume_fired`. Claude Code fires it on continuing your task, which happens at the reset or earlier if something you do in Claude Code during the wait makes usage available again. Adding usage credits, upgrading your plan and switching models are such actions, subject to a model-setting exception.

**Your computer may sleep through the reset.** Choose `quota_auto_resume_stale`. If the limit reset while the machine slept for more than about 30 minutes, Claude Code does not continue by itself and waits for you to press `Enter`. A shorter sleep has the opposite result: the task continues, and the notification is `quota_auto_resume_fired`.

**You want to know that the wait ended with the task still stopped.** Choose `quota_auto_resume_disabled`. It fires in these situations:

- `autoContinueAtUsageLimit` was turned off or the reset moved more than 24 hours away during a wait that Claude Code started on its own.
- The continued task kept hitting the limit.
- The continuation was blocked before it reached the model.

Stopping the wait yourself produces no such notification. Pressing `Esc` or `Ctrl+C`, or picking **Don't continue automatically**, does not fire `quota_auto_resume_disabled`.

An empty `matcher` fires on every notification type, so it covers all three outcomes along with unrelated types.